A meeting note recorded by a product manager can become a prototype: the note is transcribed into action items and Claude then writes the code. Teams outside engineering get client deliverables instead, including presentations, brand strategy decks and sample websites, with artifacts produced as code, PowerPoints, PDFs or websites, among other formats. Anthropic's case study describes both uses as part of the agent orchestration Notion built on Claude Managed Agents.